`FORCE_HYPERLINK=0` controls how the pull request badge appears in agent view, the Claude Code screen for background sessions that opens with `claude agents` (research preview). Setting it renders the badge on a session's row as plain text. The setting became relevant in Claude Code v2.1.217, when the badge began rendering as a hyperlink even where Claude Code can't detect terminal hyperlink support, for example over SSH or tmux. Before v2.1.217, undetected support meant a plain-text badge.